**Q: I'm a new study coordinator. What goes on the report form for a serious adverse event in the protocol that Anthropic's clinical-trial-protocol skill drafts?**

The form for a serious adverse event (SAE), as laid out in subsection 8.3.6 of the clinical-trial-protocol skill in anthropics/healthcare, begins with the participant's study ID, initials, age and sex. It records the event term, start and stop dates and outcome, then which seriousness criterion was met, such as death, life-threatening or hospitalization. Next come the severity grade on CTCAE (Common Terminology Criteria for Adverse Events), relationship to the intervention, whether the event was expected, the action taken with the intervention, and concomitant medications and procedures. An investigator narrative describes the event, its clinical course and outcome.

Follow-up reports go in as new information arrives, and a final report is filed when the SAE resolves or stabilizes.